**Q: New to this. I've added my MCP server as a custom connector in Claude. Where do I find the auto-connect screen, and what do I pick there?**

Open the connector and click **Set up** on the **Auto-connect** row. When the connector has tabs, that row sits on the **Configuration** tab. Auto-connect is Claude's name for Enterprise Managed Auth, available on Team and Enterprise plans; test it as an Owner or Primary Owner.

Under **Identity source**, choose who signs the identity assertion:

- **IdP-managed**: the organization's identity provider issues it. Follow the first step under **Setup guide** to register Claude and your connector in Okta. Okta's Cross App Access guide for AI agents covers the Okta Admin Console steps.
- **Claude-issued**: Claude issues it, and the organization needs no SSO, verified domain, or identity provider.